Owners who prefer Notion get their cash forecast page in a named destination with nothing overwritten, while Canva users get a fresh, date-named Canva Doc on each run in which tables become lists. A docx or md preference yields a DOCX or markdown file with the same content. When the Notion or Canva connector is missing, the page reverts to the HTML visual artifact and Claude explains the reason. Whatever the format, the XLSX workbook is delivered too. Anthropic's small-business plugin sets these rules in its cash-flow-snapshot skill.